Getting all of an organization's rate-limit entries from the Claude API in one response needs no paging setup. Unless a page size is given, the beta endpoint `GET /v1/organizations/rate_limits` sends every matching entry that remains in one page and reports `next_page` as `null`. A caller who prefers smaller pages picks a maximum item count between `1` and `1000` and sends it as the optional `limit` query parameter.

```bash
curl "https://api.anthropic.com/v1/organizations/rate_limits?limit=2" \
    -H 'anthropic-version: 2026-10-21' \
    -H "Authorization: Bearer $ANTHROPIC_API_KEY"
```